**Q: New to this. My connector asked the user a question through a form and got `cancel` back. What should the tool return now?**

Return an ordinary result that says the request wasn't answered, so that Claude can tell the person. This applies to elicitation, the Model Context Protocol (MCP) feature for asking the person for input through a form or link, on specification version 2026-07-28. A `cancel` can arrive without the person ever seeing your form: Claude can send it at once when it can't show a request, or when the tool call times out. Text such as "The request for a project name wasn't answered" gives Claude something clear to pass along.